**When a person must check Claude's reading of an image**

Work that demands perfect precision, or that involves sensitive image analysis, needs a human overseeing the results, and reviewing any image interpretation is the expected practice. Medicine is a clear case. An MRI or a CT is a complex diagnostic scan, which Claude Sonnet 5.6 and the other Claude models were not designed to interpret, even though general medical images are within what they can analyze. Nothing the model says replaces a professional's advice or diagnosis. These boundaries make up the healthcare applications limitation of Claude vision.